**Why Inference hooks inspection may stay off after the endpoint is fixed**

If an administrator generates a new signing secret, or saves the Inference hooks settings without necessarily editing anything, while inspection is suspended, the organization loses automatic recovery and an administrator must switch inspection back on. Without those actions, inspection resumes on its own when the organization's Inference hooks endpoint answers Anthropic's test request with a valid allow or deny verdict, no sooner than 3 minutes after the suspension began. Manual re-enabling is available in either case. The suspension is the circuit breaker trip that the Claude Compliance API logs as `inference_hooks_circuit_breaker_tripped`.